Creating or editing a Google file while staying in Claude became possible through a beta release that Anthropic made on October 6, 2026. That release consisted of three new connectors, one each for Google Docs, Google Sheets, and Google Slides, and it came out at the same time as the Claude for Google Workspace add-on.